**Q: I run faculty development sessions and have taken plenty of online courses. If I finish the Claude Academy course for educators, do I get anything I can show my department chair?**

Yes. When you pass the final quiz of AI Fluency for educators, a completion badge is added to your account. You can view the badge there, and you can share a verifiable link to it, which is what you would send to your department chair. The badge comes after a passing result, so you first need a score of 80% or higher on the final quiz, which has 6 questions and is listed on Claude Academy at about 5 minutes.